**Availability of the Plugins API**

The Plugins API, a part of the Claude API that includes the Delete Plugin endpoint (`DELETE /v1/organizations/plugins/{plugin_id}`) for permanently removing a Plugin, is available to Claude Enterprise organizations only. Two kinds of organization are excluded. Claude Platform organizations, also called Claude Console organizations, cannot use it. Neither can organizations that have HIPAA readiness enabled.